**When laying out a plugin the way anthropics/claude-plugins-official describes, is `plugin.json` the only file marked as required?**

Correct. In the standard structure from the anthropics/claude-plugins-official README, only `.claude-plugin/plugin.json`, which holds plugin metadata, is labeled required:

```
plugin-name/
├── .claude-plugin/
│   └── plugin.json      # Plugin metadata (required)
├── .mcp.json            # MCP server configuration (optional)
├── commands/            # Slash commands (optional)
├── agents/              # Agent definitions (optional)
├── skills/              # Skill definitions (optional)
└── README.md            # Documentation
```

Four items are labeled optional: `.mcp.json` for MCP server configuration, `commands/` for slash commands, `agents/` for agent definitions and `skills/` for skill definitions. `README.md` holds the documentation and carries neither label.